Two separate things can be deleted when Claude uses customer-managed encryption keys (CMEK): the key in your key management service (KMS), and the pointer record that Claude keeps for it. Removing the pointer is irreversible and has a precondition, namely that not a single workspace, active or archived, uses the key. In the Claude Console, that removal is labeled **Delete encryption key**, and it shouldn't be confused with deleting the key in the KMS.